**Q: We built an eval with `/claude-api build-eval` because we plan to switch our Claude app to a newer model. We haven't switched yet. Next step?**

Use `/claude-api migrate`. That is the claude-api skill's workflow for moving a Claude app to a newer model, and it is the next step when the eval was built for a model move that hasn't been made.

Your eval (inputs, runner and grader) and its baseline score let you measure whether the change helped, so commit it in order to rerun it on the new model. If you began in `/claude-api migrate` and it sent you to build the eval, finish making the eval durable and then go back to the migration.